**Zoom Rivet in the Zoom Plugin for Claude**

Anthropic's GitHub repository anthropics/knowledge-work-plugins contains a partner-built Claude plugin for Zoom, kept under `partner-built/zoom-plugin`. The plugin helps with planning, building and debugging Zoom integrations, and one of its skills, `rivet-sdk`, is a reference for the Zoom Rivet SDK.

The skill describes Rivet as a Node.js server-side framework, used from JavaScript or TypeScript, for building Zoom integrations. It bundles four things: OAuth and token handling, consumption of webhook events, typed wrappers around REST API endpoints, and composition of several modules into one server.

The `rivet-sdk` skill is meant to come into play after a conversation has been routed to a Rivet-based server workflow. At that point it supports implementation of auth handling, webhook consumers, API wrappers, multi-module composition or Lambda receiver patterns. It is background reference, and its front matter marks it as not invocable by the user:

```yaml
name: rivet-sdk
user-invocable: false
triggers:
  - "rivet"
  - "zoom rivet"
  - "@zoom/rivet"
  - "rivet javascript"
  - "rivet sdk"
  - "rivet webhook"
  - "rivet oauth"
  - "rivet lambda"
  - "rivet team chat"
  - "rivet chatbot"
```

Although the skill recommends Rivet for faster server-side scaffolding, it states that the framework is not mandatory. It instructs Claude to settle the user's preference when planning begins, with the question "Do you want Rivet SDK, or direct OAuth + REST without Rivet?"